The 400 default and `drop_block` differ in how a broken conversation shows itself. Both concern a replayed `thinking` block that no longer matches the `system` prompt, `tools` and messages that produced it, on Claude API models with preserved thinking. With the default, an enforced mismatch fails the request, so the problem is visible. With the opt-in `drop_block`, the request loses that reasoning silently. The Claude Fable 5.2 migration guide calls dropping a stopgap, and neither outcome removes the edit that caused the mismatch.